**Q: I thought Claude only ran in a browser tab. Is there really no app?**

There are apps. The browser is only one of three ways to reach Claude, Anthropic's AI assistant:

- **Web:** open claude.ai in a web browser and chat there.
- **Desktop:** install Claude Desktop, which is available for Mac or Windows. The download is at claude.ai/download.
- **Mobile:** download the Claude app for iOS or Android to chat on your mobile device.

So if you work on a Windows laptop and carry an iPhone, you can use Claude Desktop on the laptop and the iOS app on the phone. On any of these platforms, you must be in one of Anthropic's supported locations to access Claude.